Code that builds Claude API requests with the Anthropic Go SDK sometimes has to find out whether an optional field was filled in, or which variant of a request union holds a value. Both are questions about fields with the `omitzero` tag, which are skipped when unset. One function answers them: `param.IsOmitted`, which takes an argument of type `any`. For an illustrative params struct `p` whose `Name` is an optional `param.Opt[string]`:

```go
if param.IsOmitted(p.Name) {
	p.Name = anthropic.String("...")
}
```